**Result validation in programmatic tool calling (Claude API)**

Result validation is the check that a developer applies to a user-defined tool's output before Claude's code uses it. It matters in programmatic tool calling, where a script in the code execution container (`code_execution_20260120` or later) invokes the tool and receives a string. Such a string can hold any content, including code snippets or executable commands that the execution environment might process. Code injection becomes a risk when the tool returns data from external sources or accepts user input, and the output is then interpreted or run as code.